**A cloned project enables a plugin, but it doesn't load**

After cloning a repository whose `.claude/settings.json` turns a plugin on, you may start Claude Code and find the plugin missing. By default, this is expected when that project file is the only place enabling it: until the plugin is installed on your machine, it isn't loaded at session start. To confirm the cause, open `/plugin` and look at the **Errors** tab. If the marketplace that lists the plugin was on your machine at startup, a line there ends with `isn't installed here`.